**Auto mode as the Claude Code default**

Auto mode is one of the modes that a Claude Code session can run in. In a Claude changelog entry titled "Auto mode is becoming the default mode in Claude Code," Anthropic announced that, starting August 14, new Claude Code sessions on Pro, Max, and Team plans run in auto mode. The entry's illustration shows a new session launched with the `claude` command, with its mode line already reading "auto mode on." The change applies to new sessions on those three plans.